**Omitting `state_changes` versus sending `[]`**

`state_changes`, the event list in a browser use tool (`browser_toolset_20260801`) `browser_state` block, is left out when no event occurred, or the whole block is left out. The Claude API rejects an empty array. It also rejects two entries for one `download_id` in a block, and any field that an entry's `type` doesn't declare. This block reports tabs with no events:

```json
{
  "type": "browser_state",
  "tabs": [
    { "tab_id": "tab-1", "title": "Documentation", "url": "https://example.com/docs", "active": true }
  ]
}
```